A smart mirror prints the word "undefined" over and over where Claude's morning briefing should scroll by. Its small client reads the Claude API stream over raw HTTP, parses each event's JSON, and looks for a `text` field at the top level of the object.

The field sits one level deeper. In the raw Server-Sent Events stream, text arrives in `content_block_delta` events, each an incremental update to a content block. The update lives in `delta`, whose type is `text_delta`:

```
event: content_block_delta
data: {"type":"content_block_delta","index":0,"delta":{"type":"text_delta","text":"Hello"}}
```

The client should confirm that the event's `type` is `content_block_delta`, confirm that `delta.type` is `text_delta`, and then append `delta.text`, which here is `Hello`. Checking the inner type matters because other deltas exist: `thinking_delta` carries thinking and `input_json_delta` carries tool input. The `index` says which content block the text belongs to.